To see one complete development task carried from exploring code through debugging and testing to shipping a commit, a developer can watch a live demo of Claude Code, the tool that takes on coding work delegated from the terminal. The same session also walks through what happens under the hood when Claude Code runs. Both parts belong to Anthropic's on-demand webinar "Claude Code in an Hour: A Developer's Intro".